To start Anthropic's command-line tool, a developer on a ferry-schedule chatbot types a long folder path every single time. He built `ant`, the CLI for the Claude API, from source, eventually hunted down the binary, and has been calling it by its full location ever since.

The cause is where Go puts things. He installed with this command, which requires Go 1.26.11 or later:

```bash
go install github.com/anthropics/anthropic-cli/v2/cmd/ant@latest
```

`go install` writes the binary to `$(go env GOPATH)/bin`. His `PATH`, the list of directories the shell searches for commands, does not include that folder. Adding it fixes the problem:

```bash
export PATH="$PATH:$(go env GOPATH)/bin"
```

The step is needed only when the directory isn't already on `PATH`. With it in place, he can type `ant auth login` directly to sign in.